A product writer spots a clumsy phrase on a button in her company's app. The fix is two words, but she has to open a request and wait until a developer has time for it. Andy Reed, Senior Content Designer at Brex, used to face the same wait: updating a simple string meant filing a ticket and waiting for an engineer. After he adopted Claude Code, Anthropic's agentic coding solution, he made pull requests (PRs, proposed code changes) directly. Anthropic's October 30, 2025 article on Brex describes what he found as independence. Reed put its weight on his workload this way: "I don't know how I would have gotten even half my work done in the past month without Claude Code."